**The wait limits in my async loop already cover runaway jobs, don't they?**

They don't replace a limit on the job itself. In a Messages API loop for Claude's async tools, where slow tools run in the background, the loop's wait limits govern how long it waits for a result. The slow work needs a time limit of its own so that every call ends.

There is a second check to make when you adapt Anthropic's "Build an async tool loop" tutorial. Its slow tool is a stand-in that sleeps for 10 seconds. After you swap in real work, confirm that the cleanup code that runs when the loop stops can still stop that work, including any child processes it started.